**Textbook passage: errors with one remedy and errors with a choice**

When risk detection email or its console link is misconfigured on a self-hosted Claude Managed Agents server, the server log names the fault. Some messages leave the operator a decision, and others don't.

*A choice of two fixes.* Mail credentials are split: the user name is the `mail.username` setting, and the password is the `CMA_MAIL__PASSWORD` environment variable. Having only one of them is an error. For `mail.username is set and the mail password is not`, supply the variable or delete the user name. For `the CMA_MAIL__PASSWORD environment variable is set and mail.username is not`, supply the user name or delete the variable.

Certificate trust also has two routes. After `the certificate is signed by an authority this host does not trust`, the mail server can switch to a certificate from an authority that your server trusts, or your server can be made to trust your own certificate authority.

The message `the server offers no sign-in form this sender can use` is settled on the mail server, where turning on either `PLAIN` or `LOGIN` sign-in is enough.

*A single fix.* The `console.url` setting, which gives emails their link to the console, has a fixed shape. `console.url is not an https URL` requires an `https` address. `console.url carries a path` requires cutting the value down to scheme, host, and port.

*An investigation.* The texts `i/o timeout`, `connection refused`, and `lookup` call for two checks: whether `mail.host` and `mail.port` hold the right values, and whether the server can reach them directly.

Whichever fix applies, restart the server afterward.